An ID token issued when a user signs in with Claude expires 10 minutes after issue, so an app that needs a current one later has to get a new token. It can do that without prompting the user again if a lasting link to the user's Claude account is on record. That record is the sign-in connection. Developers relying on it are using prerelease software: Anthropic offers signing in with Claude as a Beta Service under the developer's agreement and the Service Specific Terms, its endpoints, parameters, and behavior may change, and it might not suit production.